**Why can an engineer from another workspace manage our Agent Skill? We're on Claude Models on Google Cloud (Anthropic managed), and I thought the Skill belonged to our workspace.**

It does belong to one workspace, as every Skill on that platform does, but belonging doesn't set the access boundary. Permissions come from IAM roles, and an IAM role applies to every workspace in the Google Cloud project. Workspaces therefore don't separate who can read, use, or manage Skills. If that engineer's role lets them manage Skills, it does so in your workspace as well, as long as both workspaces are in the same project.

To give groups separate access to Skills, put them in separate Google Cloud projects. Adding more workspaces inside one project won't achieve it.